A support desk at a logistics firm keeps getting tickets about plugins that nobody on the team has seen before. Staff add catalogs they found online or upload their own bundles, and each machine ends up different. The desk manager has been sending reminder emails that few people read.

Two settings in Claude Desktop handle this on third-party (3P) deployments. Version 1.37937.0, released on 2026-08-25, added `userPluginMarketplacesEnabled`, which controls whether members can add their own plugin marketplaces, and `userPluginUploadsEnabled`, which controls whether they can upload their own plugins. When a setting is off, the matching add options are hidden and attempts to add are refused. Leaving the keys unset changes nothing, so members keep both abilities after an update. To close both routes, the administrator has to turn both keys off explicitly.